**Running gateway traffic through an Amazon Bedrock guardrail**

An administrator who wants each inference request that the Claude apps gateway routes to Amazon Bedrock to carry a Bedrock guardrail configures it once, on the upstream (the inference destination) in `gateway.yaml`. Check first that the gateway server runs Claude Code v2.1.281 or newer. Only Bedrock upstreams are covered, and the principal signing the requests needs `bedrock:ApplyGuardrail`. The setting is the `guardrail` block, nested under the `provider: bedrock` entry:

```yaml
upstreams:
  - provider: bedrock
    region: us-east-1
    auth: {}
    guardrail:
      id: gr-abc123
      version: "1"
```